The `matter-workspace` skill in the regulatory-legal plugin of Anthropic's claude-for-legal repository gives Claude two safeguards to follow. The first limits reading: Claude is never to read across matters unless `Cross-matter context` is `on` in the practice-level CLAUDE.md, the file holding the practice profile. The second limits writing, and the instruction reads: "Show the user what changed and confirm before writing."